**`/ide` and connecting the Claude Code CLI to VS Code**

`/ide` is what you type in the Claude Code CLI to connect an external terminal session to the VS Code extension. Start `claude` in the folder that's open in VS Code, type the command, and select VS Code:

```
claude
/ide
```

In VS Code's integrated terminal, opened with `` Ctrl+` ``, this step is unnecessary: with the extension installed, running `claude` connects automatically. The `claude` command comes from the standalone CLI.